In 2–5 sentences, a matter file in the commercial-legal plugin (anthropics/claude-for-legal) explains what the matter concerns, who its stakeholders are, what is at stake and how it differs from the default playbook. The file also classifies the matter as a vendor MSA, customer agreement, NDA, SaaS subscription, amendment, renewal or other, and gives a one-line rationale for the choice. The matter-workspace skill's `matter.md` template puts the short description under "Key facts" and the classification under "Matter type".